**We'd like to retire the fixed key between our self-hosted Claude Managed Agents server and our model gateway. What can replace it, and what would I have to configure?**

With `inference.provider: gateway`, the setting `inference.credentials.supplier` accepts three values. A single long-lived key is the `env` supplier, which pairs with `inference.credentials.env.var`. The other two use tokens:

- `azure` gets Microsoft Entra ID tokens issued to the Azure identity of the server itself. It requires `inference.credentials.azure.scope`.
- `oauth_exchange` gets short-lived tokens, starting from an HTTP callback that returns a signed assertion. It requires the callback address in `inference.credentials.assertion.url` and the way that the server authenticates to it in `inference.credentials.assertion.auth.type`.

That auth type is `mtls` or `bearer_file`, and each one brings its own required file paths.